Novu is a plugin in the Claude marketplace, listed at claude.com/marketplace/plugins/novu. What it supplies is a set of skills for building multi-channel notifications with Novu, meaning notifications delivered over more than one channel. The plugin carries the same name as the product that its skills help a developer build with.